Dana maintains a TypeScript monorepo where the backend team wants request bodies validated a particular way. She added those instructions to `CLAUDE.md`, the file Claude Code loads into every session, so they now ride along when someone is only adjusting a button color.

A rule that matters in just one area of the codebase fits better in a Markdown file under `.claude/rules/`. A `paths:` filter in the frontmatter makes Claude Code load the file only when Claude is actually working in matching locations. Dana can move the backend instructions into `.claude/rules/api.md`:

```markdown
---
paths:
  - "src/api/**/*.ts"
---
- Validate request bodies with the zod schemas in src/api/schemas/, don't hand-roll checks
- Every new endpoint needs an entry in openapi.yaml, CI fails without it
```

With that pattern, the two rules load for TypeScript files under `src/api/` and stay out of the frontend work.